A marketing operations lead has been asked to pick the first few routines her team should package as reusable AI instructions, and she wants to see what another company chose. Zapier offers one list. In Anthropic's customer Q&A on Claude Cowork, Joe Stych, Zapier's Head of Product Marketing, gave examples of the skills his company was building. Skills, as he described them, are reusable instructions, such as ones encoding how a team writes and thinks about positioning. He mentioned three kinds: a PMM (product marketing) homepage concepting skill that covers voice, positioning and page structure; daily Slack summary workflows; and Jira triage skills. Stych offered these as examples of work in progress, so the lead can treat them as a sample of Zapier's effort and not a complete inventory.